The automation at a coffee roaster renders a Helm chart with `helm template` and applies the output to whatever install name sits in a config file. An engineer plans to bump the chart to version 3 for the link that lets Claude read roast schedules, trusting the tooling to refuse anything unsafe.

That link is an MCP tunnel in Claude Enterprise, and the trust is misplaced. Chart 3 must not be deployed over a research preview install of chart 2, yet with Argo CD or applied `helm template` output nothing stops chart 3 from replacing that install. Before preparing a Helm upgrade, the engineer checks the install being named against the earlier versions. If it turns out to be the research preview's chart 2, the tunnel is replaced: a new install named `mcp-tunnel-3` goes next to the old one, and the old install's chart is never changed.